Jonas runs IT for a community sports hall. He added a saved message to the hall's MCP server that says "Reserve court two," along with a document of court rules, and he is puzzled that no reservation ever lands in the calendar.

The server is missing a tool. An MCP resource, like the rules document, is read-only data. An MCP prompt, like the saved message, is just a message. Neither can change anything. Any action should be an MCP tool, which Claude calls when a task needs it.

Jonas adds a tool that reserves a court, in the same way that a meeting-room server offers `book_room` to book a room. His prompt stays useful: when a member sends it from Claude Code or the Claude app, Claude has a tool with which to make the reservation.